**When I list Claude Code managed settings by RBAC group in the Rust SDK, do I get the same objects as `retrieve`? Also, how do I delete a group's settings?**

Listing returns summaries, which are a different type. In the Anthropic Rust SDK, the beta call `client.beta().organization().claude_code().managed_settings().rbac_groups().list(RbacGroupListParams)` sends `GET /v1/organizations/claude_code/managed_settings/rbac_groups` and returns `Page<BetaClaudeCodeRbacGroupManagedSettingsSummary>`. By contrast, `retrieve` returns `BetaClaudeCodeRbacGroupManagedSettings` for a single group.

For deletion, call `delete(RbacGroupDeleteParams)` on the same `rbac_groups()` resource. It sends `DELETE /v1/organizations/claude_code/managed_settings/rbac_groups/{rbac_group_id}`, and the awaited result is a `BetaDeletedClaudeCodeRbacGroupManagedSettings`.